**Tool policy states in a Claude for Government connector**

**Tool policy** is the section of a Claude for Government connector where an administrator sets rules for the tools of the connected MCP server. Every tool can be switched on, switched off, or left unlisted. On Claude Desktop, a tool that is switched off is blocked, and Claude cannot use it. Leaving a tool off the list does not block it; blocking requires listing the tool and then switching it off.